**FreshTrak features compared by status: built, launching, planned and under test**

Anthropic's case study of Mid-Ohio Food Collective describes several features of FreshTrak, the food bank's software platform, at different stages. The Food Collective calls the people it serves "neighbors." Each status below is the one reported when the case study was written.

| Feature | What it does | Status |
|---|---|---|
| Self-sufficiency assessment | Case managers record a household's housing, income and health needs beyond the food visit, in the same system that handles FreshTrak Health referrals from health providers. | The team built it in a matter of weeks. |
| FreshTrak mobile app | A neighbor finds open pantries nearby, creates a profile once, reserves a visit at participating pantries, and arrives already checked in. | Its neighbor-facing flows and APIs were built with Claude, and it was described as "launching this fall." |
| Agentic verification | Claude confirms pantry hours directly with agencies, so that a family is never sent to a closed door. | It was a planned use of the Claude Developer Platform and a next step. |
| In-app assistant | It will help someone who needs housing, rent, food and childcare assistance find resources in their own language, understand what each program asks of them, and coordinate care through the Food Collective's 211 and housing data connections. | It was planned on the Claude Developer Platform, with a central Ohio pilot being scoped. |
| Paperwork help | It would help neighbors prepare paperwork for programs such as SNAP, Medicaid, housing and utility assistance. | It was a future capability. |

Paperwork help was the most tentative item. The team was working to build, test and validate it with the agencies involved, to see whether it works and belongs in the platform.

For the referral work and the assessment, the case study reports a present result: health plan partners can now see whether a referral became a visit, and whether a visit became a healthier patient.